Code that succeeds on one Claude Compliance API endpoint and gets a 400 `invalid_request_error` on another may be sending no version at all. Endpoints treat an unversioned request in two ways: some reject it with that error, and the rest handle it as version `2023-06-01`. The remedy is to include the `anthropic-version` header on each call, so that one piece of code works across all the endpoints.